The owner of a small market-research agency runs a team of agents: one weighs evidence about competitors, one sorts incoming requests, and one formats reports. She wants to spend less, but she does not want the evidence work to get shallower.

In a Claude Managed Agents multiagent team (beta, header `managed-agents-2026-04-01`), effort is the main cost lever. Higher levels allow Claude to spend more tokens on each inference call, while lower levels cap that spend. Since `effort` lives in each agent's own `model` object, every role gets its own level. Her developer can set `high` on the researcher, whose work is heavy on judgment, and drop the triage and formatting agents to `low`, which leaves the researcher's budget untouched.

The available levels are `low`, `medium`, `high`, `xhigh` and `max`. Not every model accepts all of them, and an invalid combination is rejected at agent create time.